**Quick sanity check from someone new to dreams in Claude Managed Agents: when the job is over, do I always get a usable memory store out of it?**

Only for one of the three endings. A dream, the research preview job that produces a reorganized memory store from an existing store and past sessions, stops in `completed`, `failed` or `canceled`.

`completed` is the success case: `outputs` then holds the new memory store, fully populated. `failed` means the run ended with an error, and `canceled` means the run was canceled. In those two cases the output store is left as-is, holding partial contents. You can inspect it to learn what the dream produced before it stopped. If you have no use for the partial store, clean it up yourself through the Memory Stores API.